**Q: I have a project ID. How do I look up that one project, and how do I remove it, using the Claude Compliance API?**

Both operations use the same path, and the HTTP method decides what happens:

```
GET    /v1/compliance/apps/projects/{project_id}
DELETE /v1/compliance/apps/projects/{project_id}
```

Put the project's identifier in place of `{project_id}`. The GET request returns detailed information for that specific project in an object called `ProjectRetrieveResponse`, which carries fields such as `name`, `description` and `created_at`. Sending DELETE to the path deletes the project for compliance purposes. Since only the method separates a lookup from a deletion, check which one your client sends.